Clients can resume a subscription and discard repeated events when the server ties its values to the system producing those events. Resuming relies on the upstream position, which a server implementing the Beta MCP Events extension (`io.modelcontextprotocol/events`) should encode in the cursor it hands out. Discarding repeats relies on an identifier that stays the same for one event, so the server should take the upstream system's stable event ID and send it as `eventId`.